**What differs when I answer a browser use or computer use call?**

*I have a generic result builder for my custom Claude API tools and want to reuse it.*

Two things need changing. First, a `tool_result` answering a member of either toolset has to echo the `toolset_name` value (`"computer"` or `"browser"`) from the `tool_use` block; omit it and the result is rejected.

```json
{
  "type": "tool_result",
  "tool_use_id": "toolu_01A09q90qw90lq917835lq9",
  "toolset_name": "computer",
  "content": [{ "type": "text", "text": "Done" }]
}
```

Second, the allowed `content` is narrower than for custom tools. Only `text` and `image` blocks are permitted, with one exception: a browser use result may add a single `browser_state` block. The browser's tab-management members return that block and nothing else.